**Getting a newer Claude Desktop version on each platform**

Moving to a newer Claude Desktop release, such as v5.11492.0 or later to address repeated Code tab sign-in requests, depends on the platform and on who manages updates. In an organization that has turned off auto-updates, the request goes to the administrator. Linux installs update through apt, and a Windows copy that came from the Microsoft Store can be updated in the Store. On Windows you can also open the **Help** menu, and on macOS the **Claude** menu, and choose **Check for Updates…**.